**How close is an app to its cap?**

A customer who pays for an app's Claude API requests can follow this month's spend against the cap with a delay of about a minute. The cost and usage figures for the month move more slowly, refreshing every few hours. Viewing either takes the Admin or Billing role in the customer's own organization. For Linked billing, in beta, both are on the Linked platforms page, https://platform.claude.com/keys/linked-platforms.